# Code Review: One Claude Opus 4.5 Model ID for Every Platform

A pull request adds Claude Opus 4.5 to a Python service that can run on several platforms. The submitted configuration reuses one string everywhere:

```python
MODEL_IDS = {
    "claude_api": "claude-opus-4-5",
    "bedrock_runtime": "claude-opus-4-5",
    "google_managed": "claude-opus-4-5",
    "google_anthropic_managed": "claude-opus-4-5",
    "foundry": "claude-opus-4-5",
    "claude_platform_aws": "claude-opus-4-5",
}
```

**Correct entries.** The string `claude-opus-4-5` is the alias on the Claude API, where the full model ID is `claude-opus-4-5-20251101`. It is also the ID on Microsoft Foundry and on Claude Platform on AWS. Those three lines can stay.

**Amazon Bedrock.** Claude Opus 4.5 is served on the `bedrock-runtime` endpoint through the InvokeModel and Converse APIs, and it uses a Bedrock-style ID there: `global.anthropic.claude-opus-4-5-20251101-v1:0`.

**Google Cloud.** The two Google Cloud offerings differ by one character. Claude Models on Google Cloud (Google managed) puts an `@` before the date, and Claude Models on Google Cloud (Anthropic managed) puts a hyphen there.

The corrected mapping, with the dated ID chosen for the Claude API, looks like this:

```python
MODEL_IDS = {
    "claude_api": "claude-opus-4-5-20251101",
    "bedrock_runtime": "global.anthropic.claude-opus-4-5-20251101-v1:0",
    "google_managed": "claude-opus-4-5@20251101",
    "google_anthropic_managed": "claude-opus-4-5-20251101",
    "foundry": "claude-opus-4-5",
    "claude_platform_aws": "claude-opus-4-5",
}
```

**Choice of model.** The reviewer also questions adding this model at all. Claude Opus 4.5, which came out on November 24, 2025, has been deprecated on the Claude API since November 23, 2026. Calls to it still work, but its retirement is set for January 22, 2027. The review asks the author to target Claude Opus 5.6, the recommended replacement, or to explain why the older model is needed until then.